"Reliable knowledge cutoff" names the date through which a Claude model's knowledge is most extensive and reliable. Claude Opus 5.6 and Claude Sonnet 5.6 have a cutoff of October 2026. Claude Fable 5.2 and Claude Haiku 5.5 have an earlier one, June 2026. In the case of Claude Fable 5.2, the training data cutoff is also June 2026.